**When `user.message` is accepted (Claude Managed Agents, beta)**

`user.message` events can be sent while scripts and tool calls are open in a session with async tools. The API accepts one at `requires_action` too, although it still rejects a message in a few cases. Timing on the agent's side varies. The agent can read the message and respond before its scripts end, or read it later, and the reply might not arrive until a script gives output.